A developer is adding a settings screen to a writing-assistant browser extension's admin panel. It has a dropdown of Claude models, which he currently fills from a hand-typed list. He would rather fetch the list from the API, and he wonders how much access that takes.

Read-only access is enough on Claude Models on Google Cloud (Anthropic managed). Two IAM permissions govern the Models routes. `models.list` authorizes `GET /v1/models`, which suits the dropdown. `models.get` authorizes `GET /v1/models/{model_id}`, for looking up one model by its ID.

Both permissions appear in each predefined role: `roles/claude.admin`, `roles/claude.user` and `roles/claude.viewer`. If the panel's backend only reads, he grants it `roles/claude.viewer` on the Google Cloud project. A backend that already holds `roles/claude.user` for sending messages can call both routes without any additional grant.